**Notes attached to the Unity Session Join Pattern**

The Unity Session Join Pattern, a Zoom Video SDK example in the Zoom plugin for Claude (anthropics/knowledge-work-plugins), ends with two notes about event handlers. The first reads "Bind/unbind Unity event handlers during scene lifecycle." The second reads "Guard against stale handlers when reloading scenes." The example's C# method binds one such handler:

```csharp
zoomSdk.OnSessionJoin += HandleSessionJoin;
```

The method contains no unbinding step or stale-handler guard, so those two points appear only in the notes.